**Is there a Claude plugin for Grafana if we run our own Grafana server?**

Yes. The Claude marketplace lists a plugin called Grafana (self-hosted) at claude.com/marketplace/plugins/grafana-mcp. It is meant for self-hosted Grafana, or for any Grafana that has a service-account token. The plugin works through the Grafana MCP server, which runs locally in Docker. By that route it gives access to dashboards, Prometheus, Loki, alerting, incidents and OnCall. If your team operates its own Grafana and can supply a service-account token for it, your setup matches what the Grafana (self-hosted) plugin is built for.